Suppose you highlight a function in VS Code and ask, "What does this do?" without pasting any code. Claude knows the selected text and which file is open, and if the answer depends on other files, it can search the project and read them. This is the default behavior of the chat panel in the Claude Code extension for VS Code.